**Grain of the OEE calculation**

On grain, the `daily-production-report` skill in Anthropic's Claude for Manufacturing plugin tells Claude to compute OEE (availability × performance × quality) per asset or per line and to state which was used. It warns that an OEE averaged across a cell of five machines hides the one machine causing the problem. For naming the grouping, Claude is to use the plant's own word, whether cell, line or work center, as given in the `## Plant context` block.